**Decision guide: empty input, empty results and skipped checks in tres-wallets-upload**

The tres-wallets-upload skill in the TRES Finance plugin for Claude Code onboards wallets and exchange accounts into Tres Finance through the TRES MCP server. These questions cover what it tells Claude to do when expected data is absent or a check does not run.

**Has the user provided any wallets?** With no uploaded file and no typed wallets, Claude prompts the user either to upload a file or to use the manual table.

**Does the batch exceed 200 wallets?** If it does, Claude skips the API check for existing wallets and displays an informational note. The skill otherwise lists the existing-wallet check among its mandatory API steps.

**Is a wallet already in Tres?** Such a wallet gets a yellow ⚠️ warning and is not treated as an error. Claude proceeds with it, because the API will update the wallet that is already there.

**Did the exchange list come back empty?** The `allValidatedExchanges` query supplies the live list of supported exchanges. When it returns nothing, Claude falls back to telling the user and giving the link https://help.tres.finance.

**Did the credential fields come back empty?** The `exchangeRequiredFields` query reports which credentials a selected exchange requires:

```graphql
query ExchangeRequiredFields {
  exchangeRequiredFields {
    requiredFields(exchangeName: "<exchange_id_lowercase>") {
      name
      type
      description
      mapping
    }
  }
}
```

An empty reply leads Claude to inform the user that this exchange may need manual setup and to link to the guide.

The two empty-query cases therefore differ in their message, since only the empty `exchangeRequiredFields` result carries the mention of possible manual setup.